A library's e-book acquisition agent writes its own sentence whenever a file arrives, because its author assumed that magnified views and tab switches couldn't carry such news. They can. With the browser use tool (`browser_toolset_20260801`), you put download entries in the `state_changes` of a `browser_state` block, and the API composes what Claude reads in this order:

1. The text your application returned.
2. A blank line.
3. One line for each download entry, in the order you sent them.
4. The Tab Context footer (the API's summary of open tabs), when one applies.

Download lines appear on every kind of member result, including `zoom` and tab-management results such as `switch_tab`. If the result has no `text` block, the lines become a text block of their own. The hand-written sentences can go, since you don't need to describe the download yourself.